Suppose a pod authenticating through Idira Secure Workload Access gets back `401` with the error type `authentication_error` when it tries to reach the Claude API through Workload Identity Federation. The next step is to learn why the exchange of its JWT-SVID (SPIFFE identity token) was refused, so that the matching fix can be applied. That reason is shown in the Claude Console, on the tab that displays the workload's token exchanges: **Authentication events**.